**How to put a time limit on an advisor consultation (Claude Managed Agents, Python)**

In Claude Managed Agents (beta), an agent with an advisor can consult that second model mid-turn. Each consultation runs in a thread that the platform spawns under the name `anthropic.advisor`. An application that wants slow consultations cut short can cancel that thread and leave the agent working.

1. **Notice the start.** Start a timer on the `session.thread_created` event whose `agent_name` is `anthropic.advisor`.
2. **Identify the thread.** In the session's thread list, an advisor thread has `agent` equal to `{"type": "advisor", "model": ...}`, showing the model you configured, and its `parent_thread_id` points to the primary thread. It is listed like other children but does not count toward the limit of 25 child threads.
3. **Interrupt that thread alone** when the timer runs out:

```python
# advisor_thread_id: the advisor thread's session_thread_id
client.beta.sessions.events.send(
    session.id,
    events=[{"type": "user.interrupt", "session_thread_id": advisor_thread_id}],
)
```

4. **Keep reading the stream.** The agent is given a generic notice and goes on with its turn. An abandoned consultation is handled the same way as one that fails by itself, and neither fails the turn.

Two mistakes change the result. Omitting `session_thread_id` makes the interrupt session-level. All threads then halt, the primary among them, and the advisor thread terminates with no advice delivered. Firing too late is the other mistake. The advisor thread terminates itself when it is done, and an interrupt that names a terminated thread returns a 400, so cancel the timer on `session.thread_status_terminated`. That event does not prove the advice has arrived, since delivery is not guaranteed to come before it.